**Q: Legal wants links to the contracts behind our Claude usage on Microsoft Foundry. What do I send them, and does Hosted on Azure change the list?**

Send Anthropic's Commercial Terms of Service (https://www.anthropic.com/legal/commercial-terms) and its Data Processing Addendum (https://www.anthropic.com/legal/data-processing-addendum). Those are Anthropic's data use terms, and they govern calls to Claude through Microsoft Foundry under both hosting options, Hosted on Azure and Hosted on Anthropic. Microsoft's terms belong on the list too, because they also apply to your use of Foundry.

Check one thing first: whether your company negotiated an agreement with Anthropic that covers Foundry. If it did, that agreement is the document to consult for Anthropic's data use terms, in place of the two standard ones.